**Does Anthropic or my organization set the clock on local sessions?**

*My understanding was that Anthropic alone fixes how long transcripts from users' machines stay in the Claude Compliance API. A colleague disagrees.*

Your colleague has a point. Anthropic controls local session transcript retention by default, at 6 years. Once your organization sets a finite custom conversation retention period, control moves to you and that period governs. In organizations with HIPAA readiness enabled, the figure is 30 days.

Two details catch people out. The custom period applies even when it is shorter than 6 years. And lengthening it afterward does not restore transcripts that have already expired. Any local transcript that you must keep beyond the custom period has to be exported before it expires.